**Why a Claude Code session can run below the effort you asked for**

Suppose you choose `xhigh` while on Opus 4.6 and the session runs at `high`. Opus 4.6 has no `xhigh`, so Claude Code steps down to the nearest supported level beneath it and does not move up to `max`. The general rule for an unsupported effort level is to use the highest supported one that doesn't exceed what you set. A cap is another thing that limits the choice: both an organization and your own settings can restrict which effort levels a model offers.